Hard-coding a model's limits means that someone has to read them and type them into the program. A team working with Claude Haiku 4.5, the legacy Haiku model with a 200K-token context window and 64K max output, has another option: it can ask for the model's limits and capabilities programmatically. The Claude Platform feature that answers such queries is the Models API.